**What should I save from the bootstrap output?**

*About to run `cma-server-admin bootstrap` for our self-hosted Claude Managed Agents workers. What comes out, and is the key permanent?*

The admin CLI prints three export lines, a command that starts a worker, and the key's ID and expiry. The export lines and key details look like this:

```text
export ANTHROPIC_BASE_URL='http://127.0.0.1:8400'
export ANTHROPIC_ENVIRONMENT_ID='env_...'
export ANTHROPIC_ENVIRONMENT_KEY='sk-ant-oat01-...'
# key id: 'etok_...'  expires: '...'
```

Store three things in your secret manager: the environment key (`sk-ant-oat01-...`), its ID (`etok_...`) and its expiry. Do it immediately, because the command shows the key only once.

The key isn't permanent. It stops working after 365 days, so replace it before that date.